A prompt template is a prompt with a marked slot where the input gets filled in, and an example-constrained Claude prompt can take this form. Anthropic's market-intelligence prompt opens with the role and task, marks the input's place with `{{DATA}}` inside `<data>` tags, and then moves on to the sample format:

```text
As a Market Intelligence AI, your task is to analyze data about our competitors. Here is our competitor data:
<data>
{{DATA}}
</data>

Output following this example format:
```

The sample `<competitor>` block comes directly after that last line.